The Agent SDK Development Plugin is a plugin for creating and verifying Claude Agent SDK applications written in Python or TypeScript. It lives in the folder `plugins/agent-sdk-dev` of Anthropic's `claude-plugins-official` repository on GitHub. Its README describes it as covering the whole lifecycle of building such an application, starting with the initial scaffolding of a project and ending with verification against best practices and the patterns in the official documentation.